**Cost-plausibility screen: inclusion errors versus exclusion errors**

By design, the cost-plausibility screen in a Claude model × effort search leans one way: a doubtful tier stays in the grid. An inclusion error costs little, because the entry probe is that tier's cheapest cell and a fail there prunes a whole column of the grid. An exclusion error is silent. Only the on-fail extension trigger can catch it, the rule that probes the above-grid tier's low-effort cell when the top row's low cell fails and its passing cells price near that tier.